**Questions and answers: writing a `SessionStore` for the Python Agent SDK**

A `SessionStore` mirrors Claude Agent SDK session transcripts to storage you run. These questions come up when implementing one in Python.

**What is the least I have to write?** Two async methods:

```python
async def append(self, key: SessionKey, entries: list[SessionStoreEntry]) -> None: ...
async def load(self, key: SessionKey) -> list[SessionStoreEntry] | None: ...
```

The TypeScript forms are `append(key: SessionKey, entries: SessionStoreEntry[]): Promise<void>` and `load(key: SessionKey): Promise<SessionStoreEntry[] | null>`.

**What arrives in `entries`?** While a query runs, the SDK passes batches of transcript entries to `append`. They are JSON-safe objects, each matching one line in the local JSONL transcript.

**What does a summary entry contain?** A store that implements the optional `list_session_summaries` returns entries of this type:

```python
class SessionSummaryEntry(TypedDict):
    session_id: str
    mtime: int
    data: dict[str, Any]
```

TypeScript spells the first field `sessionId`.

**May I read or reshape `data`?** No. It is opaque, SDK-owned state, and the store's job is to persist it verbatim.

**Where does `mtime` come from?** It is the time the summary sidecar was written to storage. Take it from the same clock source as the `mtime` values that `list_sessions` returns.

**Do I need locking?** You do if you maintain summaries. Updating one inside `append` means reading the sidecar, folding in the new batch with the `fold_session_summary` helper, and writing the result. Concurrent `append` calls for the same session can race on that sidecar. The fold is a pure function, so serialize the surrounding sequence with a transaction, a compare-and-swap, or a per-session lock.